**Which environment settings leave claude.ai plugin sync working**

Claude Code needs to fetch feature flags from Anthropic before a terminal session will sync or load your claude.ai plugins. To keep syncing available on v2.1.341 or later, you can set just `DISABLE_TELEMETRY` or `DO_NOT_TRACK`, provided you don't also direct `ANTHROPIC_BASE_URL` to a non-Anthropic host, since that combination stops the sync. One example of a variable that turns off the feature flag fetch, and the synced plugins with it, is `CLAUDE_CODE_DISABLE_NONESSENTIAL_TRAFFIC`.